Code should not assume that it will find JSON text in a Claude API response when the request asks for both a response schema and validated tool calls. A `tool_use` block means Claude chose to call the tool first, and a `text` block carries the JSON answer, so the handler needs to inspect every block's type. This situation arises when JSON outputs (`output_config.format`) and strict tool use (`strict: true`) share one request. Either feature also works alone.